**Code Mode in `~/.claude/settings.json`**

`~/.claude/settings.json` is Claude Code's user settings file, and an `env` block saved there turns on Code Mode for every new session. Code Mode is the experimental feature (v2.1.323 or later) in which Claude writes JavaScript to make its tool calls. Save this block, then start `claude`:

```json
{
  "env": {
    "CLAUDE_CODE_EXPERIMENTAL_CODE_MODE": "1"
  }
}
```

The same block has no effect in a project's settings files. Claude Code ignores the variable there, which means that a repository you clone can't turn on Code Mode for you.